**Q: I want Claude to look things up online and read pages. Does it matter which cloud I call it through?**

It matters a lot. You need two server-side tools, web search and web fetch, and their coverage differs.

| Platform | Web search | Web fetch |
|---|---|---|
| Claude API | GA | GA |
| Claude Platform on AWS | GA | GA |
| Amazon Bedrock | No | No |
| Google Cloud Vertex AI | GA | No |
| Microsoft Foundry | GA | GA |

GA means generally available, though some versions are limited. Vertex AI offers only the basic `web_search_20250305`, without the dynamic filtering of `_20260209`. Foundry deployments that are Hosted on Azure get only basic `web_search_20250305` and basic `web_fetch_20250910`.